**Q: After I run /signature-request, how do I tell whether my contract actually went out, and does it say anything about chasing people who don't sign?**

Look at the Status heading of the report. In the /signature-request skill from Anthropic's Legal Productivity Plugin (anthropics/knowledge-work-plugins), the output template gives the status as one of three values: "Sent for signature", "Ready to send" or "Issues to resolve first". Only the first indicates that the document has been sent.

Below the status, a Next Steps list covers three points: what to expect after sending, the expected turnaround time, and follow-up if the document is not signed within a set number of days. The template writes that number as "X days" and does not fix a value.